**When the plan says `signature_date` but the form says `signature_date_signed`**

A near-miss field name is easier to repair when Claude can see the real options. If Claude's plan file in an Agent Skill refers to `signature_date`, the script that checks the plan can report "Field 'signature_date' not found. Available fields: customer_name, order_total, signature_date_signed". The missing name and the valid names appear together, which helps Claude debug the issue. Output of this kind is the mark of a verbose validation script.